A hobby forum's moderation helper exports long discussion threads for Claude to summarize. The posts, written by strangers, are full of markup, and the developer currently passes them along unchanged.

When async tools on the Messages API deliver a late `tool_result` for a slow call, the real output in it is untrusted text. Say where it came from and escape its angle brackets, replacing `<` with `&lt;` and `>` with `&gt;`. Anthropic's Python loop labels test output with a line like "Output of the tests of api:", and the forum can copy the pattern:

```python
return f"Export of thread {thread}:\n" + output.replace("<", "&lt;").replace(">", "&gt;")
```

The same treatment applies to an error message that quotes the output, so a failed export needs escaping too. The label has a second use: repeating what identifies the work can help Claude tell calls apart when several exports are running.